Missing a single checklist line was enough to fail an attempt in Anthropic's comparison of two Haiku models on agent work. Claude Sonnet 4.6 acted as the grader, so the reported pass rates are tied to its judgments. Under that all-or-nothing rule, a run of Claude Haiku 4.5 on October 8, 2026 reached 63%, and three runs of Claude Haiku 5.5 across October 8 and 9 landed between 91% and 93%. The benchmark was Anthropic's internal set of 79 scripted tasks executed as Claude Managed Agents sessions.